**Q: I assumed the demand-letter folders in the litigation-legal plugin are named counterparty first, so all the Acme letters would start with "acme". Is that how it works?**

A: No, the letter type comes first. In the Litigation Counsel plugin (`litigation-legal`) of Anthropic's claude-for-legal repository, each folder under `demand-letters/` is named with a slug in the pattern `[type]-[counterparty]-[yyyy-mm]`: type, then counterparty, then year and month. The folder's README offers these illustrative examples:

```
payment-acme-2026-04
ceasedesist-competitor-x-2026-04
breach-supplier-2026-04
separation-smith-2026-04
preservation-vendor-2026-04
```

The type prefixes in those examples are `payment`, `ceasedesist`, `breach`, `separation` and `preservation`. A payment demand to Acme dated April 2026 is therefore `payment-acme-2026-04`.